**Q: Could we make computer use a quiet default in our app, with no notice to customers? It's just another Claude API feature, right?**

It shouldn't be switched on silently. Before you enable the computer use tool in your own product, tell end users about the relevant risks and obtain their consent.

Computer use also differs from an ordinary API feature. The tool gives Claude screenshots plus mouse and keyboard control of a desktop environment, which brings risks that standard API features don't have. Those risks rise when Claude interacts with the internet. One example is prompt injection, where instructions on a webpage or in an image might override yours. Put the explanation and the consent step ahead of the moment the feature turns on.